**Am I correct that `quickdesign meta insights` pulls live numbers while `quickdesign meta report` might be behind?**

Correct. In the QuickDesign CLI, `insights` queries the live Meta API and takes 10–30 seconds. It returns an account-level timeseries plus a comparison with the previous period. You set the window with a preset or with explicit dates:

```bash
quickdesign meta insights --account act_X --preset last_30d --human
quickdesign meta insights --account act_X --since 2026-05-01 --until 2026-05-31
quickdesign meta report --account act_X --preset last_30d --human
```

The third command, `report`, works at a different level: it breaks results down per creative. Its data is cached, so it may lag reality.